Harvest season is near, and the developer of a vineyard's grape-tracking software is writing a helper that builds the JSON for an agent's spending ceiling. She expects to need two versions, one for starting a run and another for adjusting it midway.

One version is enough. A session budget in Claude Managed Agents (beta header `managed-agents-2026-04-01`) has a single shape over raw HTTP:

```json
"budget": {
  "type": "limit",
  "max_list_cost": { "amount": "2500", "currency": "USD" }
}
```

That object goes in the body of `POST /v1/sessions` to create a capped session, and in the body of `POST /v1/sessions/$SESSION_ID` to update the cap. Her helper needs to vary only `amount`, a count of cents sent as an integer string, so `"2500"` means $25.00. The cap is a hard limit, measured at list prices, and USD is the only currency. A budget can be added only at creation, and an updated cap must exceed the list cost already consumed.